**My Inference hooks server receives prompt events fine but has never seen a `tool_call`. What am I missing?**

Check two settings in your Claude Enterprise organization. The `tool_call` event fires only when **Validate tool calls** is on, and it also needs **Check prompts and tool calls**. The second setting is on by default and also drives the `prompt` event, so if prompts are arriving, **Validate tool calls** is the one to look at first.

With both on, `tool_call` fires whenever Claude's response contains tool calls, before any of them runs. Your AI security server, the HTTPS service that evaluates requests, returns a single allow or deny verdict, and that one verdict covers all the tool calls in the response.